**Q: I'm building on Claude Managed Agents in Ruby and want streamed deltas. I see "event delta streaming" and "threads delta streaming" mentioned. Did those come in the same SDK version?**

They came in different versions of the Anthropic Ruby SDK. Event delta streaming for Managed Agents arrived in version 1.53.0 on 2026-06-30. That release also added agent overrides, reverse pagination, vault credential injection scoping, and webhook events for agents and deployments.

Threads delta streaming followed in version 1.57.0 on 2026-07-22, together with Managed Agents model effort and initial session events. Version 1.53.0 is the minimum for event deltas, and 1.57.0 is the minimum for thread deltas, so choose 1.57.0 or later to get both.